For a review agent to find source code at `/workspace/repo`, the repository is mounted there when the session is created. Claude Managed Agents (beta) takes the repository URL, the mount path, an authorization token and a branch to check out as one object. With the TypeScript SDK, that object has `type: "github_repository"` and is listed under `resources` in `client.beta.sessions.create()`, next to the existing agent and environment.

```typescript
const session = await client.beta.sessions.create({
  agent: { type: "agent", id: agent.id, version: agent.version },
  environment_id: environment.id,
  async_tools: { type: "enabled" },
  resources: [
    {
      type: "github_repository",
      url: "https://github.com/owner/repo",
      mount_path: "/workspace/repo",
      authorization_token: process.env.GITHUB_TOKEN,
      checkout: { type: "branch", name: "main" },
    },
  ],
});
```